# Review of a team runbook entry: the 1M context error in Claude Code

The draft entry for a Team plan reads:

> If you see `Usage credits required for 1M context`, we are out of quota. Run `/usage-credits` and carry on.

**Comment 1: the diagnosis is wrong.** Most Claude Code usage-limit errors do mean an account or plan quota was reached, but this one is an entitlement check. Two others belong on the same list of exceptions: `Server is temporarily limiting requests`, a server-side throttle unconnected to plan quota, and `The prompt to confirm went unanswered`, raised when a usage-credits consent prompt closes unanswered regardless of quota.

**Comment 2: "carry on" skips steps.** On Team and Enterprise, `/usage-credits` only requests usage credits from the admin; it turns on metered billing for the 1M variant on Pro, Max, and Ultra. After credits are on, the user has to restart Claude Code or start a new session, as the message directs. The session holds the standard context limit until then.

**Comment 3: Desktop users see no command.** In a session run by the Claude Desktop app, the hint on Team and Enterprise plans says to turn on usage credits at claude.ai/admin-settings/usage or ask the admin. On other plans it points to the claude.ai usage settings page.

**Comment 4: add the route without credits.** Someone who explicitly picked a `[1m]` model can run `/model` and select one lacking that suffix. If the error survives, look for a 1M model ID in another configuration location.

**Comment 5: mention the picker setting.** This environment variable removes 1M variants from the model picker entirely:

```bash
export CLAUDE_CODE_DISABLE_1M_CONTEXT=1
```